**`generate_tool_call_response()` has side effects**

Despite a name that suggests formatting, `generate_tool_call_response()` on the Python tool runner (a beta part of the Claude API SDK) actually runs the tools. For that reason it is restricted to turns whose `stop_reason` is `tool_use` or `pause_turn`. Any other value, `max_tokens` for example, means the loop ends at that point and the method is never called for the turn.

```python
message = stream.get_final_message()
if message.stop_reason not in ("tool_use", "pause_turn"):
    break  # no tool execution for this turn
tool_turn = runner.generate_tool_call_response()
```